After moving to Claude on Google Cloud, a used-car valuation assistant stopped reporting any lost reasoning, and the team took that as good news. Its HTTP code adds one `anthropic-beta` header line per beta, with `thinking-binding-controls-2026-08-01` coming from a separate module.

Google Cloud reads only one `anthropic-beta` header and ignores the rest, so a beta on an extra line may never arrive. Several betas go in a single header, separated by commas (the second name here is a placeholder):

```
anthropic-beta: thinking-binding-controls-2026-08-01,<other-beta-name>
```

The quiet responses prove nothing. Without `thinking-binding-controls-2026-08-01`, a response has no `input_transformations`, the field that reports dropped thinking blocks, and drops happen silently. The team should merge the headers before concluding that its history is clean, keeping in mind that not every platform accepts every beta.